**Troubleshooting: a scheduled Claude ticket router is slow or makes too many calls**

*Applies to:* pull-based ticket routing with the Claude API, in which your code collects the newest tickets from the support ticket system on a given schedule and routes them at the moment of each pull.

**Symptom A: new tickets sit unrouted for a long time.**
Check the schedule. Routing happens at pull time, so a ticket that arrives just after one pull waits for the next. A pull frequency that is too low might make the whole process overly slow. Shorten the interval between pulls.

**Symptom B: the router keeps calling the ticket system and finds nothing new.**
The likely cause is the opposite setting. When the pull frequency is too high, the code might make unnecessary calls to the support ticket system. Lengthen the interval.

**When neither adjustment is satisfactory.**
These two fixes work against each other: raising the frequency moves you toward symptom B, and lowering it moves you toward symptom A. If no interval suits your workload, look at push-based integration. There, the ticket system (Zendesk, for example) sends a webhook event to your routing service, and the event triggers the code that classifies the intent and routes the ticket. Your code has no pull schedule to tune in that design.

Switching has a cost. Push-based routing requires you to expose a public endpoint so that the webhook events can reach your service.